**Q: As a bookkeeper, I'd expect the ledger to win over the payment processor and the online store when the business pulse picks its revenue figure. Does it?**

It does. The business-pulse skill in Anthropic's Small Business plugin takes revenue from a single source and chooses it in a fixed order: the ledger first, then the processor, then the storefront. The ledger means whichever one is connected, and if two are connected, it is the one the owner has named as the source of record. Sources below the chosen one aren't ignored. They supply detail such as channel splits, product splits, and settlement timing, but not totals. The skill's example shows a ledger giving the total and a storefront giving detail:

```
Revenue — AUD 43,200 MTD (source: Xero; Shopify used for product mix)
```